On the Claude API, `agent-memory-2026-07-22` has to be sent without `managed-agents-2026-04-01` when the call targets a memory store, the beta Claude Managed Agents feature for memory that lasts across sessions. A memory store call that carries both beta headers returns a 400 error. Code that sets beta headers explicitly should replace `managed-agents-2026-04-01` with `agent-memory-2026-07-22` on those calls instead of adding a second beta. Session endpoints, including attaching a memory store to a session, use `managed-agents-2026-04-01`.